Is "moderately difficult" the right label for a lace shawl? The developer of a knitting-pattern classifier on the Claude API wrote every expected label in the eval alone and has no second reader to challenge them.

Anthropic's eval health checklist suggests a periodic label check by a strong model. The model gets three things to read: the cases, the rubric (the written scoring criteria) and a few graded transcripts, which are model runs together with the grades they received. It is then asked where a reasonable person would disagree with the label.

The developer assembles the pattern descriptions with their labels, the rubric defining each difficulty level and several scored runs, and poses that question. She reviews the labels that come back as disputable, and she repeats the check periodically instead of running it once.